**Is `sessions connect` basically a log tail?**

*I've always treated CLI "attach" commands as passive. I assume the one for Claude Managed Agents just prints output.*

It does more than print. `ant beta:sessions connect`, available in `ant` CLI 1.32.0 or later, first loads the transcript of an existing Managed Agents session and then follows it live while the agent works. That covers the log-tail part. The same view also gives you three ways to step in: send the agent a message, interrupt it, or allow or deny a tool call that is waiting for approval. If you notice the agent heading in the wrong direction, you can correct it from the screen where you saw the problem.

```bash
ant beta:sessions connect sesn_011CZkZAtmR3yMPDzynEDxu7
```